# FAQ: where the MCP connector runs and how its data is handled

The MCP connector lets Claude use tools on remote Model Context Protocol (MCP) servers without a separate MCP client.

**Is it out of beta on any model?**
No. Its status is beta on every model.

**Which platforms offer it through both APIs?**
The Claude API, Claude Platform on AWS, and Claude Models on Google Cloud (Anthropic managed). On these three, both the Messages API and Claude Managed Agents have it in beta for all models.

**What about Microsoft Foundry?**
Foundry has the connector in beta for all models through the Messages API. Managed Agents is not among the listed options for the connector there.

**Which beta header does a Messages API request need on Claude Platform on AWS or Microsoft Foundry?**
Either `mcp-client-2026-11-21` or `mcp-client-2025-11-20`. A third value, `mcp-client-2026-09-15`, is listed for the Claude API and Claude Models on Google Cloud (Anthropic managed), but not for these two platforms.

**With Managed Agents, where do server credentials go?**
The MCP servers are declared on the agent. Credentials arrive per session, through a reference to a vault, which keeps secrets out of the agent definition.

**Is the connector covered by zero data retention (ZDR)?**
It is not eligible for ZDR, and it is not HIPAA eligible either. This applies to `/v1/messages` requests that include `mcp_servers`. Data exchanged with MCP servers, tool definitions and execution results included, is kept under Anthropic's standard retention policy.